**The end-to-end fraud-review agent on Claude Managed Agents**

The fraud-review agent in the Claude Cookbook is a Claude Managed Agent that reviews flagged transactions. It grounds each recommendation in MongoDB retrieval signals (vector, full-text, hybrid and graph), which it reaches through custom tools executed on the host side, the approach the cookbook calls Path A. On risky cases it pauses for a human. Its decisions, along with an append-only audit trail, are written to the same MongoDB Atlas cluster that serves the retrieval.